# Reference: The 19 Tools of the Promptless Plugin for Claude

Promptless, a plugin on the Claude marketplace for working with documentation, lists 19 tools. The marketplace shows them as one alphabetical list; the table below sorts them into groups by what their names refer to.

| Group | Count | Tools |
|---|---|---|
| Documentation | 6 | `list_doc_collections`, `list_documentation_files`, `read_documentation_file`, `search_documentation`, `edit_documentation_file`, `write_documentation_file` |
| Suggestions and change requests | 5 | `search_suggestions`, `get_suggestion_diff`, `update_suggestion`, `close_suggestion`, `request_changes` |
| Tasks | 6 | `submit_documentation_task`, `get_task_status`, `list_recent_tasks`, `wait_for_task_update`, `send_task_message`, `answer_task_question` |
| Other | 2 | `connect_integration`, `get_account_status` |

The groups differ in what their names act on. Among the documentation tools, two list (collections and files), one reads a file, one searches, and two alter content, with editing and writing kept as separate tools.

Four tools carry the word "suggestion" in their names, and they cover searching, getting a diff, updating and closing. `request_changes` is placed beside them here even though its name lacks that word.

Every task tool has "task" or "tasks" in its name. One submits a documentation task, three follow progress by getting status, listing recent tasks or waiting for an update, and two exchange words about a task by sending a message or answering a question.

Six, five, six and two add up to the full 19.